**Listing a session's files from a language without the SDK in our stack**

*Our ops tooling makes HTTP requests directly or shells out to CLIs. How can it see what a Claude Managed Agents session produced?*

Both routes work. For a direct HTTP request to the Files API's list operation, add the session ID as a query parameter and send the Managed Agents beta header:

```
?scope_id=<session_id>
anthropic-beta: managed-agents-2026-04-01
```

With the `ant` CLI, the same two pieces become flags:

```
ant beta:files list --scope-id <session_id> --beta managed-agents-2026-04-01
```

Don't drop the beta value in either form, because filtering by `scope_id` requires it. Note the spelling difference too: the query parameter uses an underscore, and the CLI flag uses a hyphen.